"Security posture" is an item in the sidebar of claude.ai Organization settings, and selecting it opens a page whose heading reads "Security Center". The two names refer to the same feature. Its job is comparison: it sets the organization's Claude settings beside the security controls that Anthropic recommends and reports how they line up. Security posture is a reporting tool only, so its evaluation leaves every setting as it was.